Tier 3, Nice-to-Haves (Concession Candidates), is the lowest level of the Negotiation Priority Framework in the `/review-contract` skill, which belongs to the Legal plugin in Anthropic's knowledge-work-plugins repository. These issues improve the organization's position but can be conceded strategically. The skill names four: preferred governing law (if the alternative is acceptable), notice period preferences, minor definitional improvements, and insurance certificate requirements.